Ravi is planning a change of signing keys at his identity provider. First he has to learn how Anthropic gets the keys it uses to check signatures on that provider's tokens, because the setup was done by someone who has since moved teams.

The `anthropic_federation_issuers` data source in the Anthropic Terraform provider reports this in each issuer's `jwks` attribute. JWKS stands for JSON Web Key Set, and the attribute describes how signing keys are obtained for signature verification. It has three nested read-only attributes: `discovery`, `explicit_url` and `inline`.

```hcl
data "anthropic_federation_issuers" "all" {}

output "key_sources" {
  value = { for i in data.anthropic_federation_issuers.all.items : i.id => i.jwks }
}
```

Under `discovery` Ravi will find `discovery_base` and `ca_cert_pem`, under `explicit_url` he will find `url` and `ca_cert_pem`, and under `inline` he will find `keys`.